A genealogy site opens a research workspace the moment a visitor clicks "Trace this family," but the visitor may spend a minute typing the actual question. The developer wants the agent's machinery warming up during that minute without the agent running off on an empty request.

Claude Managed Agents (beta) behaves this way by default. A session is an agent instance inside an environment. When it is created without `initial_events` (`initialEvents` in Java and PHP, `InitialEvents` in C# and Go), it is only registered, and it does no work until events arrive. The environment's sandbox starts provisioning at creation anyway, so the first tool call does not wait on it.

The site can therefore create the session on the click, leave `initial_events` out, and send the question as a user event once the visitor submits it.